**I need two guarantees: Claude always calls a tool, and the arguments always fit my schema. Does forcing the call cover both?**

To get both, pair two settings in the Claude API. Set the `tool_choice` type to `any`, which obliges Claude to call one of your tools, and enable strict tool use by adding `strict: true` to your tool definitions. Together they guarantee a call whose inputs match the schema. In a Python SDK request:

```python
tool_choice={"type": "any"}  # request parameter
```

and in each tool definition, next to `input_schema`:

```python
"strict": True
```

The combination needs a model that accepts forced tool use, such as Claude Opus 5. Type `any` returns a 400 error on Claude Fable 5.2 and 5.1, Claude Mythos 5.2 and 5.1, Claude Opus 5.6 and 5.5, and Claude Sonnet 5.6 and 5.5.